# How to equip a Managed Agents session for an outcome

In Claude Managed Agents, an outcome is a target result that the agent works toward while a grader scores its output against a rubric. Outcomes are used through the Managed Agents API, which is in beta and supports them on all of its models. Three neighboring features help prepare and steer such a session.

**1. Supply the input files.** When the agent needs material to work from, such as historical financial data for a valuation model, upload the files and mount them in the session's sandbox. The agent can then read and process them there.

**2. Register credentials.** Authentication is the job of vaults. A vault lets the developer register credentials for an individual user, and this happens when the session is being created.

**3. Start the outcome.** Send the session a `user.define_outcome` event with a description and a rubric, which is required:

```json
{
  "type": "user.define_outcome",
  "description": "Build a DCF model for Costco in .xlsx",
  "rubric": { "type": "file", "file_id": "file_01..." },
  "max_iterations": 5
}
```

**4. Follow and steer the work.** The session event stream is the channel for sending events and streaming responses, and it allows a running session to be interrupted or redirected. A `user.message` event directs the agent as it works, although none is required. A `user.interrupt` event pauses the current outcome and sets the `result` of `span.outcome_evaluation_end` to `interrupted`, after which a new outcome can be started.